**What should our approval gates for Agent Skills actually check?**

Set gates on five dimensions, and apply them before any Agent Skill is deployed in your organization:

1. **Triggering accuracy:** the Skill activates on the right queries and stays quiet on unrelated ones.
2. **Isolation behavior:** the Skill functions correctly by itself.
3. **Coexistence:** adding the Skill doesn't make other Skills worse.
4. **Instruction following:** Claude carries out the Skill's instructions accurately.
5. **Output quality:** the results are correct and useful.

Three of these line up with the ways a Skill can degrade an agent: incorrect triggering, conflicts with other Skills, and poor instructions.